# Five Misconceptions About Claude Tag Bundles

A Claude Tag Bundle is a named set of access, such as connectors and repositories, that is attached to a Slack channel or workspace so that Claude can use a team's tools there. The Claude Tag API that manages these attachments is in beta and is open only to Claude Enterprise organizations. These five beliefs about it are wrong.

**"A cleanup script can delete old Bundles."** Deletion happens only in claude.ai, which is also where organization owners and Claude Tag admins can create Bundles. The API attaches a Bundle, detaches it, and changes parts of it.

**"Attaching a Bundle gets a new channel ready."** An attachment never sets a channel up. Setup comes first, because a channel or workspace has no ID in the API until it is set up.

**"The channel ID from Slack will do."** The API expects its own channel ID, which begins with `slch_` and differs from Slack's ID. The other prefixes are `slws_` for a workspace, `capp_` for a Bundle, and `btgt_` for a Bundle target, the name for a single attachment.

**"Sending the attach request twice creates two attachments."** If the Bundle is already attached in that place, the second request returns the existing Bundle target.

**"Only the admin who attached a Bundle can use it."** Members of the channel can use its Bundles through Claude. For that reason, a sensitive Bundle should go only on private channels. Attaching at the workspace level widens the audience further, since the Bundle then reaches the workspace's public channels along with its private ones.